**Q: I'm new to Anthropic's email-agent demo. Once an action template has been written, what actually happens between that and an email going out?**

The action-creator skill in the email-agent demo (in the anthropics/claude-agent-sdk-demos repository) lays out five steps. An action template is a TypeScript file defining a reusable email operation.

1. The agent discovers the template by reading the available actions during conversation.
2. It creates an action instance, supplying specific parameters for the user's situation.
3. The instance appears to the user as a clickable button in the chat.
4. The user clicks, and the action executes with its pre-filled parameters.
5. A success or failure message is shown in the chat.

The first two steps belong to the agent, and execution waits for the user's click. The demo is intended for local development only, not for production.